Can a Rust log-analysis daemon resend a declined Claude request to a backup model the way a colleague's Python script does? A security tooling engineer asks this after hunting for the class in the Rust SDK.

The script relies on client-side refusal fallback middleware, a beta feature that retries responses ending in `stop_reason: "refusal"` on models from a fallback list. It ships in the Python, TypeScript, C#, Go, Java, PHP and Ruby SDKs. The Rust SDK doesn't include it, and neither does the `ant` CLI, so the daemon and any shell scripts built on `ant` can't use it.

PHP has a narrower gap. The middleware handles only Create a Message calls made through the beta namespace, and the PHP clients for Amazon Bedrock (`bedrock-mantle`) and Microsoft Foundry have no such namespace. On those two clients, the developer writes the refusal retry in application code.